A first tool use integration on Claude 4 or a later model can receive two or three tool calls in one response even though the developer enabled nothing special. This happens when the request benefits from multiple tools, such as a question covering both weather and local time. The behavior is called parallel tool use, and it is on by default in the Claude API. To stop it, give `tool_choice` the field `disable_parallel_tool_use` with the value `true`.